The `retry-after` header accompanies a 429 from `POST /v1/organizations/users/{user_id}/sign_out`, the Admin API's beta member sign-out for Claude Enterprise, and says when to try again. The 429 means that the organization has gone over the rate limit shared by Admin API endpoints. Sign-out requests count toward that common limit and have no separate one of their own.